The ip-clause-review skill in the ip-legal plugin of Anthropic's claude-for-legal repository sets a decision posture for ambiguous intellectual property language. It applies in two situations: when a clause could be read to allocate IP either way, and when it is unclear whether the drafter's chosen words achieve the stated intent. In both, the skill instructs Claude to flag the clause for attorney review and to surface the factors cutting both ways. Its instruction on the alternative is direct: "Do not silently decide a subjective allocation question."